**Reference note: committed files in Anthropic's AI-native SDLC**

Anthropic's AI-native SDLC playbook (August 21, 2026) describes a software development lifecycle held together by committed artifacts, meaning outputs written to version control. A stage ends by writing one, and the next stage begins by reading it.

**Stage artifacts.** The playbook's list includes intent.md, spec.md, plan.md, the diff and its tests, the PR with its review findings, and the incident record. These fall into two groups. Early stages produce mostly .md files, since one file can be read and acted on by both a product owner and an agent. Starting at Build, the artifact is code and its records.

**Knowledge files.** In the Build stage, AI generates the tests and the code, and institutional knowledge is maintained as versioned, machine-readable CLAUDE.md files and skills. The traditional practice was to handwrite tests and code and to write documentation after the main development. Testing changes alongside: continuous evals are woven through implementation in place of QA gates at stage boundaries.

**Audit function.** Taken together, the commits record who asked for what, what the agent produced and who approved it, so the chain serves as the audit trail.

**The pressures behind the redesign.** The playbook identifies three results of a build phase that runs faster than the traditional process allows for. Plan, review/test and deploy become the main bottleneck because they still move at human speed. Manual line-by-line review falls behind once agents write most of the diff. Exceptions continue to route through meetings and committees that meet weekly or monthly, which raises governance costs.